Searching the Claude API Go SDK for a rate-limit class to match against is the wrong approach, because Go does not follow the class-per-status catch chain of the Python, TypeScript, Ruby, Java, C# and PHP SDKs. The distinguishing information is the HTTP status, read from `StatusCode` after `errors.As` succeeds. Whatever the non-2xx status was, the value being unwrapped is an `*anthropic.Error`.

```go
var apierr *anthropic.Error
if errors.As(err, &apierr) {
    fmt.Println(apierr.StatusCode)
}
```